**Discover and Run: the two phases of `openshell-policy` compared**

The `openshell-policy` quickstart in anthropics/claude-quickstarts governs the network access of Claude Managed Agents in NVIDIA OpenShell sandboxes. Its README argues that a single `policy.yaml` falls short once a second kind of agent exists: each kind's reach must be decided, every sandbox (hand-edited ones too) must be held to it, and a new agent's needs must be learned without opening everything and reading logs. Each kind of agent gets a ceiling, a signed file stating the most access its sessions may hold, and the quickstart is used in two phases.

| | Discover (staging) | Run (production) |
|---|---|---|
| Question | What does this agent need? | Is it held to what we agreed? |
| Blocked agent | Proposes a rule, approved only if the policy with that rule still proves inside the ceiling ("grow") | Stays blocked and says so, because proposals are off |
| Starting policy | "Promote" and "shrink" turn what sessions used, and stopped using, into a `policy.yaml` diff that a person reads and merges | Frozen, changed only by a reviewed commit proved in CI |
| Services | Dispatcher, reviewer, audit collector | Dispatcher and audit collector; the reviewer only answers "no" |

In Discover, a promoted policy must prove inside the ceiling, and a shrunk policy inside both the previous policy and the ceiling.

One thing is common to both columns: the README names the ceiling as the security boundary. Grow, promote and shrink keep standing access close to actual use, which limits what an accident can touch. They do not defend against an agent that has been turned against its operator, since it can ask for anything inside the ceiling and receive it. The README advises signing only a ceiling you would accept an agent holding in full, and reading the threat model in `ARCHITECTURE.md` before relying on the design.